**Check methods for end-customer ZDR, by situation**

The method for checking whether end customers (your own customers) qualify for zero data retention (ZDR) on Claude Platform varies with what Anthropic has told you:

| Situation | Method |
|---|---|
| Anthropic approved your criteria in writing | Apply them to every end customer, then check those who miss them against Anthropic's eligibility list |
| No approved criteria | Get the eligibility list |
| Anthropic said end customers apply to it directly | Follow "Let end customers apply for zero data retention" instead |

The check itself applies to certain models.